**Which databases does the bio-research plugin reach, and what stage of research is it aimed at?**

The bio-research plugin in Anthropic's anthropics/knowledge-work-plugins repository is aimed at early-stage life sciences R&D. It connects Claude to preclinical research tools and databases for literature search, genomics analysis and target prioritization, with the goal of accelerating that work. Its ten listed connectors, which wire Claude to external tools via MCP servers, are PubMed, BioRender, bioRxiv, ClinicalTrials.gov, ChEMBL, Synapse, Wiley, Owkin, Open Targets and Benchling.